A product counsel at a fitness app company cleared a new AI feature on the condition that users be told about it. Weeks later he asks himself whether the company's AI policy ever promised that kind of notice.

The policy-monitor skill of the ai-governance-legal plugin (GitHub repository anthropics/claude-for-legal) covers this case in sweep mode, which scans saved outputs for policy drift. For use case triage results with CONDITIONAL or APPROVED outcomes, the skill has Claude extract the use case classified, the tier assigned and the conditions imposed.

It then has Claude flag three things: new use case categories that aren't in the use case registry, conditions that imply policy commitments, and newly approved practices that expand policy scope. The skill's own example of such a condition is "must disclose to affected parties", which prompts the check of whether the policy says the company does this.